**My GitHub files in a Cowork project are stale**

*I added files from GitHub to my Cowork project last week. A teammate merged changes yesterday, but Claude still sees the old text. I thought these stayed in sync?*

They don't. In organizations that deploy Claude Desktop with their own model provider and have the GitHub connector set up, the files you add from a repository are copies on your computer, and they never update by themselves. Choose **Sync now** to fetch the newest version.

Local edits are safe. If you or Claude changed a copy, that copy stays in the project as a file of its own, and **Sync now** places the repository's version beside it. Where the organization has turned on the project coordinator, projects have neither **GitHub** nor **Sync now**.